Generation in the Claude Messages API can be made to end at custom strings, such as `"END"` or `"STOP"`, by passing them in `stop_sequences`. Once Claude emits one of them, the response comes back with its `stop_reason` set to `"stop_sequence"`. That value says only that some sequence matched. An application that supplied several strings learns which one it was by reading the response's `stop_sequence` field.